**Setting up a fresh MacBook with Homebrew Python for a Claude Platform on AWS project. What do I install, and is there anything to do first?**

Create a virtual environment first, then install the Python SDK with its `aws` extra:

```bash
python3 -m venv .venv && source .venv/bin/activate
pip install -U "anthropic[aws]"
```

The first line matters on your setup. With Homebrew Python on macOS, or any other externally managed Python environment, `pip install` can fail with a PEP 668 `externally-managed-environment` error. Creating and activating a virtual environment beforehand avoids that error.

The second line is the install command for Claude Platform on AWS in Python. It gives you `AnthropicAWS`, the client for this platform, which is in beta.